`usage.cache_read_input_tokens`, when it is high on a Claude Messages API turn that passed a real `previous_message_id` to cache diagnostics, can mean one of two things. If the response shows `diagnostics: null`, the prompt cache hit. If `cache_miss_reason` carries a `*_changed` type (`model_changed`, `system_changed`, `tools_changed` or `messages_changed`), part of the prompt changed late while an earlier `cache_control` breakpoint still hit. That second combination is rare. It deserves a fix, though its impact is low.